A staff engineer has just settled a long debate over which database to adopt and wants a record that someone can consult in the future. The stakeholder-update skill in Anthropic's product-management plugin offers the Architecture Decision Record (ADR), a format for documenting important decisions for future reference. It has a title and five sections:

```
# [Decision Title]

## Status
[Proposed / Accepted / Deprecated / Superseded by ADR-XXX]

## Context

## Decision

## Consequences

## Alternatives Considered
```

Context describes the situation that requires a decision and the forces at play. Decision states clearly and directly what was decided. Consequences lists positive effects, negative effects or accepted tradeoffs, and what the choice enables or prevents in the future. Alternatives Considered says what each other option was and why it was rejected.